**Questions and answers: how Kepler checks its AI research platform**

Kepler Finance is a research platform from the startup Kepler that uses Claude for reasoning and interpretation. These answers draw on Anthropic's April 30, 2026 article, which describes a pipeline using Opus 4.7 and Sonnet 4.6.

*How can an analyst check a number?*
Results arrive in the desk's Excel template, and one click leads from a number to its exact line item, highlighted in the source document. Upstream, Claude interprets the question against the entire corpus and reconciles terminology that differs between companies and time periods. Kepler's retrieval layer then pulls figures from verified SEC filings and does the computation.

*What is tested before a change goes live?*
Every prompt change, model upgrade and context modification runs against thousands of cases. Kepler's automated evaluation pipelines hold Claude's output up to known-correct answers at each stage, looking at both the structured plan and the final computed result.

*What happens when a test fails?*
The team can locate the cause in one of three places: Claude's reasoning, the context it was given, or the downstream execution.

*How does Kepler respond to a new Claude release?*
It benchmarks the new model version within hours of Anthropic shipping it. The results show the stages that improve, the stages that regress and the stages whose prompts need adjusting.

*Why does context get so much attention?*
Kepler found that Claude produced better results on precisely defined tasks supplied with structured domain knowledge, definitions, and hard boundaries on what to resolve versus what to escalate. CTO John McRaven says that in finance the model can't be the whole system and is treated as one stage in a pipeline. In his words, "Prompt engineering optimizes a call while content engineering optimizes the system around it."